The verification rules for workload authorization grants cover Claude Managed Agents only. These grants are short-lived JWTs that identify an agent (beta, by request), and their format is based on the Workload Authorization Grant draft specification. Claude Tag's tokens have a different format and don't pass the same checks. To accept those, follow "Connect an authorization server" in the Claude Tag federated-access documentation at https://claude.com/docs/claude-tag/admins/federated-access/authorization-server.